**`BetaManagedAgentsBedrockSessionThreadAgentEntry`**

`BetaManagedAgentsBedrockSessionThreadAgentEntry` is a type in the beta Managed Agents API for Amazon Bedrock, listed in the reference as Beta Managed Agents Bedrock Session Thread Agent Entry. It is defined as equal to another type, `BetaManagedAgentsBedrockSessionThreadAgent`:

```
BetaManagedAgentsBedrockSessionThreadAgentEntry = BetaManagedAgentsBedrockSessionThreadAgent
```

Its description reads "The resolved agent a `session_thread` runs." Here `session_thread` refers to a thread of a session, the resource that the Amazon Bedrock threads endpoints list, get and archive.